# The Renewal Register in the renewal-tracker Skill

The renewal-tracker skill belongs to the commercial-legal plugin in Anthropic's claude-for-legal GitHub repository. It keeps a register of contract renewals, shows which cancel-by deadlines are approaching, and warns before a notice window closes. A cancel-by deadline is the last date on which notice can take effect and stop a renewal. The skill is intended for requests like "what's renewing soon", "did we miss a cancellation window" and "add this to the renewal tracker". It can also run on a schedule, and it accepts handoffs from the saas-msa-review skill.

The register is a YAML file at `~/.claude/plugins/config/claude-for-legal/commercial-legal/renewal-register.yaml`. That path is in the config directory, so the file survives plugin updates.

The fields of an entry can be read in five groups:

| Group | Fields |
|---|---|
| Identity | `counterparty`, `agreement`, `business_owner`, `clm_id`, `docusign_envelope` |
| Term | `signed_date`, `initial_term_end`, `current_term_end`, `renewal_mechanism` |
| Notice | `notice_period_days`, `notice_method`, `transit_buffer_days` |
| Deadlines | `cancel_by_calendar`, `cancel_by_effective`, `send_by_effective`, `cancel_by_roll_note`, `cancel_by_provenance` |
| Money and state | `price_on_renewal`, `annual_value`, `notes`, `status` |

The `status` field takes one of four values: active, cancelled, renewed or lapsed.

Two fields record the end of a term, and they have different jobs. `initial_term_end` is stored for the record, while cancel-by dates are computed from `current_term_end`, because after year one only the current term end yields a correct date. When the cancel window passes with no notice given and the contract renews automatically, the skill directs Claude to propose a new `current_term_end`, `cancel_by_effective` and `send_by_effective` and to ask the user to confirm the update.